A market-research service produces long competitor reports and picks unfinished work back up with a resumption token. The developer set a cap of five searches, yet one report's logs show more than five in total, and he suspects a bug.

This is the expected behavior of Claude's web search tool with Resumable Messages, which are in beta. When a turn is resumed with a resumption token, `max_uses` applies to each request and not to the whole turn. The turn as a whole can therefore make more than `max_uses` calls.

```json
{"type": "web_search_20250305", "name": "web_search", "max_uses": 5}
```

With this definition, five is the ceiling per request in a token-resumed turn. When estimating how many searches a report may run, he should account for the number of resumed requests as well as the cap.